**`policy_attestations` on beta user profiles**

`policy_attestations` is a field of beta user profiles in the Anthropic C# SDK. As of version 13.18.0 (2026-12-07), reading or writing it required passing the beta value `platform-efs-attestation-2026-11-05`. Each value was an object, and null withdrew it. The eligibility list methods sent that beta value on their own. Passing `user-profiles-2026-08-18` or `user-profiles-2026-09-04` returned the corresponding older format, which the SDK's types did not describe.